**Retry now or later after a Claude Code release verification failure**

After `claude install` or `claude update` prints `Release verification failed for Claude Code`, the value in parentheses decides when to retry. By default, wait and repeat the command later. A recurring failure should be reported, along with the complete message text, regardless of the value. The one case where you simply rerun the same command from your shell is a value beginning with `sidecar_fetch_`.